# Migration checklist: moving a long-running agent to Claude Fable 5.2

An agent written for an older Claude model often manages its own conversation history. Claude Fable 5.2 has preserved thinking, as do Claude Opus 5.5, Claude Sonnet 5.5 and Claude Haiku 5.5. On such models, when the application edits an earlier turn, the thinking blocks that already come after that turn become invalid, and the Claude API can answer the request with a 400 error. Go through these items before switching.

1. **Find code that rewrites old tool results, and remove it.** The typical case is a client-side prune. The one that Anthropic tested ran at every task boundary and swapped each search result longer than 2,000 characters for a one-line extract. That counts as editing an earlier turn, so it has no place on Claude Fable 5.2.

2. **Replace it with a server-side feature.** Server-side compaction is the substitute for the prune, because it isn't treated as rewriting a tool result. Server-side context editing isn't either.

3. **Know which feature does which job.** Context editing clears tool results that have gone stale. Automatic compaction, triggered at its threshold, keeps a long loop from carrying its entire history into each new request.

4. **Find code that strips thinking blocks.** Assistant turns must go back exactly as the API returned them. Leaving out their thinking blocks can make the request fail, or it can raise the number of output tokens that you pay for.

5. **Treat turns kept after a compaction as a special case.** If the agent retains some turns after the compaction's summary, separate rules decide when their thinking is sent back and when it is removed. Requests can still fail at this point, so look up the rules for compaction with preserved thinking and test this path.